Not every event in a C# tool runner stream is text, so a console app that shows only Claude's words has to filter. The filter narrows in two steps, from the event to its content block delta and from that delta to its text variant. In the beta tool runner of Claude's C# SDK, those steps are `TryPickContentBlockDelta` on the event and `TryPickText` on the delta event's `Delta`, after which the `Text` property gives the characters to print.

```csharp
// inside: await foreach (var streamEvent in stream)
if (streamEvent.TryPickContentBlockDelta(out var deltaEvent)
    && deltaEvent.Delta.TryPickText(out var textDelta))
{
    Console.Write(textDelta.Text);
}
```